Lena, who administers Claude Enterprise for a law firm, wants to know why a paralegal can use a connector that his team was never given. She has been opening his groups one by one and comparing the custom roles attached to each.

"View effective role" gives the answer in one place. In Organization settings > Members, she opens the "⋮" menu on the right side of the paralegal's row and selects "View effective role." The modal lists every capability, admin permission and connector that he has across all his roles. Each item carries a "Granted by" label naming the role that provides it, so she can see which role supplies the connector.

The same check is available for a group from Organization settings > Groups, which suits a spot-check of a whole team after migrating it to custom roles.